# Design note: three ways the Bedrock course extends Claude beyond basic requests

The Claude Academy course "Claude with Amazon Bedrock" follows the use of Claude models through the AWS Bedrock API from basic requests up to advanced agent implementations. Its scope takes in API calls, tool use, RAG (retrieval augmented generation) pipelines, MCP servers, and automation with Claude Code and computer use. Three of its modules concern what Claude can be connected to or can act on, and each suits a different design need.

**Custom tools.** When an app needs Claude to call the app's own functions, the relevant module is "Tool use", at 13 lessons. It covers function calling, tool interactions that span multiple turns, batch tool calling, and built-in utilities. The course has learners design these custom tools with JSON Schema, a format for describing JSON structure.

**A protocol for modular applications.** When the design calls for separate servers and clients, the "Model Context Protocol" module applies. Over 12 lessons it treats MCP as the protocol for building modular AI applications. The work consists of defining custom tools and resources, implementing MCP servers and clients, and handling the full integration lifecycle.

**Anthropic's own tools.** When the need is automation, the 7-lesson "Agents" module shows two tools from Anthropic in action. Computer Use automates UI interactions, while Claude Code accelerates development workflows.

The modules overlap in places. Custom tools are defined in both the tool use and MCP modules, and "Agents" includes MCP integration patterns. They are listed in the order Tool use, Model Context Protocol, Agents, with the RAG module between the first two.